Does adopting a monitoring add-on mean signing up for its maker's platform too? Hye-jin, a site reliability engineer at a logistics company, asks this when a colleague suggests tracking the team's Claude Code sessions. Her company already runs a backend that accepts OpenTelemetry data, and she would rather keep everything in one place.

With the Dash0 plugin for Claude Code, she has a choice of destination. The plugin, made by Dash0, records tool calls, LLM invocations, token usage, and errors as OpenTelemetry (OTel) traces, and it can send that telemetry either to Dash0 or to any OpenTelemetry-compatible backend. A backend in this sense is the system that receives the telemetry. The condition is compatibility with OpenTelemetry, which Hye-jin's existing system meets, so she can direct the Claude Code traces there. A team that prefers Dash0 can send them to Dash0 instead.